**Actions requiring explicit permission in Claude in Chrome**

Actions requiring explicit permission are steps that Claude in Chrome (paid plans) needs you to approve regardless of your permission mode, whether "Manually approve," "Automatically approve," or "Skip all approvals." The list has four entries:

- Modifying permissions settings
- Granting authorizations
- Inputting potentially sensitive information into websites
- Permanent deletions, namely emptying trash or deleting emails, files, or messages